**From scanned pages to plain text on stdout**

Getting readable text out of `scan.pdf` with Claude takes a user message with two content blocks: a base64 `document` block holding the PDF and a `text` block with the instruction. In the reply from `claude-opus-5-6`, a thinking block can come first, so the output filter matches on type rather than position. Anthropic's CLI does all of this with `ant messages create`:

```sh
ant messages create --model claude-opus-5-6 --max-tokens 1024 --message '{role: user, content: [{type: document, source: {type: base64, media_type: application/pdf, data: "@./scan.pdf"}}, {type: text, text: "Extract the text from this scanned document."}]}' --transform 'content.#(type=="text").text' -r
```